**Browser support for SharedArrayBuffer**

SharedArrayBuffer support, which several Zoom Web SDK video features require, starts at specific browser versions listed in the HD Video Resolution guide of the partner-built Zoom plugin (Anthropic's knowledge-work-plugins repository). The minimums are Chrome 68+, Edge 79+, Firefox 79+, Safari 15.2+ on macOS along with iOS 15.2+, and Opera 73+. The guide adds a note that Safari requires newer versions and may have limitations.